**Short list of trusted sites, or short list of unwanted ones**

Before restricting a web tool in Claude Managed Agents (beta header `managed-agents-2026-04-01`), decide which set is easier to write down. If the agent should use only a few known sites, those hosts go in `allowed_domains`. If a few hosts must stay out of reach, they go in `blocked_domains`. The decision is made separately for `web_search` and `web_fetch`, since each tool has its own config entry. Combining the two lists within one entry produces a 400 `invalid_request_error` containing `Only one of allowed_domains or blocked_domains may be set.`